**Update Bundle in the Anthropic PHP SDK**

Update Bundle is the operation that sets a Claude Tag Bundle's instructions. It was added to the Anthropic PHP SDK in version 1.9.0, released on 2026-11-16. In that same release, the Bundle object began to be returned with its instructions, so PHP code can both set and read them.